**The metadata server wants an "audience" when I request an identity token. What do I put there for calling Claude, and does it need to line up with anything else?**

Use `https://api.anthropic.com`, the audience in Anthropic's Workload Identity Federation setup for Google Cloud. The same string shows up in three places:

1. The federation rule, as `match.audience`.
2. The token request, as the `audience` query parameter on the metadata server URL, or as the value passed to `fetch_id_token` in Python.
3. The decoded token, as the `aud` claim that you confirm while verifying.

```python
AUDIENCE = "https://api.anthropic.com"
request = google.auth.transport.requests.Request()
token = google.oauth2.id_token.fetch_id_token(request, AUDIENCE)
```

Setting the rule's audience to the exact value that you request makes the rule reject Google tokens issued for other consumers.